**If I uninstall the Claude Code extension from VS Code, am I signed out automatically? And can I still do it afterwards if I forgot?**

Uninstalling doesn't sign you out. The saved login stays on the computer, and the Claude Code CLI uses that same login. While the extension is still installed, type `/logout` in its prompt box. If it's already gone, the standalone CLI can do the job at any time:

```bash
claude auth logout
```

Be aware that logging out costs more than the account login, because your saved MCP server logins and plugin secrets are lost as well.